**`sessions.resources.retrieve`, `update`, `delete` (Anthropic Python SDK, beta)**

`retrieve`, `update` and `delete` on `client.beta.sessions.resources` operate on one resource of a Managed Agents session, located at `/v1/sessions/{session_id}/resources/{resource_id}`. In the Anthropic Python SDK, `retrieve` is a GET returning `ResourceRetrieveResponse`, `update` is a POST returning `ResourceUpdateResponse`, and `delete` is a DELETE returning `BetaManagedAgentsDeleteSessionResource`. These beta methods take `resource_id` first and `session_id` by keyword only, and `update` alone accepts `**params`.

```python
# client: Anthropic Python SDK client; params: request parameters
client.beta.sessions.resources.retrieve(resource_id, session_id=session_id)
client.beta.sessions.resources.update(resource_id, session_id=session_id, **params)
client.beta.sessions.resources.delete(resource_id, session_id=session_id)
```